**I'm grouping failed SSO sign-ins by identity provider, and some rows have no connection ID. Is data being dropped?**

An empty value is expected in two situations. On the `sso_login_failed` activity in the Claude Compliance API feed (`GET /v1/compliance/activities`), `idp_connection_id` identifies the identity provider connection that the failed sign-in came through. When the attempt wasn't matched to one of the parent organization's identity provider connections, the field is `null` or absent. It is also absent on activities that were recorded before the field was introduced. A missing field can therefore mean either an unmatched sign-in or an older record, so give your report a bucket for failures with no connection ID.